**A warning about `path_prefix` values**

`path_prefix`, the optional argument of the `anthropic_beta_bedrock_memories` data source in the Anthropic Terraform provider, limits a memory store listing to memories whose path starts with a given prefix, such as `/notes/`. Its value appears in request URLs. For that reason, the documentation says not to include secrets or personally identifiable information in it.